**We push our Claude Tag config from a deploy job. Once read-only mode is on, is it safe to run the job once and forget about it?**

No. Read-only mode in the Claude Tag API (beta, Claude Enterprise organizations only) refuses many manual changes in claude.ai and Slack, but it still allows some. When a person makes an allowed change, it can replace the value that your job wrote, because the later change wins. For example, `reply_mode` stays editable, so someone can overwrite your value after the job finishes.

Your config is more exposed whenever the mode is off. During that time, people can replace any Claude Tag setting and any Bundle attachment that you set through the API.